Priya works late on a purple-tinted terminal and dislikes several parts of the Claude Code interface at once: the spinner color, the plan mode border, the backgrounds on code diffs, and the strip behind her own messages. She assumes each fix needs its own file.

One custom theme handles all of them. A Claude Code custom theme is a JSON file in `~/.claude/themes/`, and its `overrides` object can mix color tokens from different groups. She saves this as `~/.claude/themes/midnight.json`:

```json
{
  "name": "Midnight",
  "base": "dark",
  "overrides": {
    "claude": "#a78bfa",
    "planMode": "#38bdf8",
    "diffAdded": "#14532d",
    "diffRemoved": "#7f1d1d",
    "userMessageBackground": "#1e1b4b"
  }
}
```

The file recolors the brand accent, the plan mode border, both diff backgrounds, and the message background. Tokens she leaves out fall through to the `dark` preset. She picks Midnight in `/theme`; if this first theme file doesn't appear there, she restarts Claude Code once.